**I've contributed to MCP for a while and I'm confused about timing. Does work on the next spec release wait until the current one ships?**

Planning doesn't wait. SEP-3398, accepted on 2026-10-14, makes successive Model Context Protocol release cycles overlap by two months. Planning for the next release begins 2 months before the current release. On the current release day that planning ends and the next cycle's Core Maintainer review window opens.

The overlap happens twice a year. From late January to late March, the March release is stabilizing while the September release is being planned. From late July to late September, the September release is stabilizing while the following March cycle is being planned.